A new plant manager inherits a site where a predecessor set up the assistant. He wants a quick way to see which of the plant's systems are connected, which arrive as files and which don't exist.

The `onboarding` skill of the Claude for Manufacturing plugin records exactly this during the Systems step of its interview. Each answer is written in the profile under the `### Systems` heading, with the system's name and one of four values:

- `live (supported)`
- `live (custom)`
- `file`
- `none`

The answers come from four categories of question: orders and invoicing, design or CAD, maintenance, and documents and email. The plugin's supported connectors are Microsoft 365, Oracle NetSuite, Infor M3 and Autodesk Fusion. Reading the name and value for each entry tells the manager how that system was recorded.